**Is DevExpress's Dx Winforms plugin for Claude just about data grids? My WinForms app also has scheduling, charts and a ribbon.**

No, its scope is wider than grids. Dx Winforms, the DevExpress plugin in the Claude marketplace, provides DevExpress WinForms skills for fourteen named areas. On the data side, these are the Data Grid, Tree List, Pivot Grid, Property Grid, Charts and Data Editors. The list also names Layout Management, Ribbon and Bars, Accordion and Tab Control. Rounding it out are the Scheduler, AI Chat, Loading Indicators and the MVVM Framework. All three things that you mention appear there, as Scheduler, Charts, and Ribbon and Bars.